On a whiteboard, a solutions architect has drawn three tiers: a director agent that delegates to manager agents, which delegate in turn to workers. Before she writes the Terraform, she checks whether the hierarchy is allowed.

It is not allowed through the coordinator list. In the `anthropic_beta_agent` resource of the Anthropic Terraform provider, `multiagent.coordinator.agents` names the agents that a coordinator may spawn as session threads, and every referenced agent has to meet three conditions. It must exist, it must not be archived, and it must not itself have `multiagent` set. The last condition gives a depth limit of 1.

Her manager agents would need their own `multiagent` configuration in order to delegate, which rules them out as entries. She can instead list the workers directly under the director, up to 20 entries, provided that each one exists and is unarchived.